Whether a Claude for Government organization keeps its own copy of a tenant's plugin, or its own settings for one, became visible on the **Plugins** card in release 2026.12.07.1. Uploads changed too: one that would remove plugins prompted first, and a dropped folder or a file modified after selection came with a reason when it couldn't be uploaded. Those prompts and reasons belonged to the **Add plugins** dialog.